**The `.env` file in the Agent SDK workshop**

The `.env` file is where the Claude Agent SDK workshop (`anthropics/agent-sdk-workshop`) keeps secrets, including keys for any real integration you add. Put the new key next to `ANTHROPIC_API_KEY`:

```
ANTHROPIC_API_KEY=sk-ant-...
KB_API_KEY=your-kb-key
```

The `load_dotenv()` call in `agent_base.py` picks up everything in the file, so a Python tool can then read the value:

```python
os.environ["KB_API_KEY"]
```